# Troubleshooting rejected requests to Get Chat Project Usage

These entries apply to `GET /v1/organizations/analytics/apps/chat/projects`, the beta Claude API endpoint that reports per-project chat activity to Claude Enterprise organizations using a `read:analytics` key.

**The error says that the date is too recent.** Data typically becomes available one day late, and the lag varies by query. The error names the latest available day, so retry with that day. Recent figures may still be revised by a few percent over the following days.

**`ending_date` is not accepted.** Check three rules. The parameter is valid only with `starting_date`, it can be no later than today, and it can be no more than 366 days after `starting_date`. If a day seems to be missing from an accepted range, remember that `ending_date` is exclusive. Omitting it ends the range at today, a value resolved on the first page and kept for later pages.

**A 400 follows `order_by=message_count`.** The only supported sort field is `project_id`, which is also the default. The direction, `order`, is `asc` or `desc` and defaults to `asc` for that field.

**A 400 follows a valid sort field.** Look for `group_by[]`, or a filter on `rbac_group_id` or `user_id`, in the same request. With any of those present, both `order_by` and a lone `order` are refused. Remove the sort parameters.

**A 400 follows a new filter.** Only `project_id`, `rbac_group_id` and `user_id` work as `filter[]` dimensions, written as `dimension:value`, such as `filter[]=rbac_group_id:{id}`. The list is capped at 100 entries.

**A filtered result is narrower than expected.** Filters on different dimensions combine with AND, while repeated values of one dimension combine with OR.